`slack_default` is one of the `type` values a setting source can carry in the beta Claude Tag API. A setting source is the entry in a Slack channel's `sources` object that says where a setting's value comes from. This variant, `BetaClaudeTagSlackDefaultSettingSource`, means the organization's Slack defaults supply the value. Those defaults have no identifier, so `type` is the object's only field:

```json
{"type": "slack_default"}
```

The `slack_channel` and `slack_workspace` sources differ here, because they also carry an ID.